**Deleting a Bundle Domain compared with detaching a Bundle**

The beta Claude Tag organization API has DELETE requests for two different things that belong to a Bundle, the object that holds Plugins, repositories, credentials, and domains. One removes a Bundle Domain, an entry that allows or blocks requests to hosts. The other removes a Bundle Target, which represents the Bundle's attachment to a Slack channel or a Slack workspace.

| | Delete Bundle Domain | Detach Bundle |
|---|---|---|
| Request | `DELETE /v1/organizations/claude_tag/bundles/{bundle_id}/domains/{domain_id}` | `DELETE /v1/organizations/claude_tag/bundles/{bundle_id}/targets/{target_id}` |
| What is removed | One Bundle Domain | The attachment to one Slack channel or Slack workspace |
| What follows | Requests the entry allowed or blocked are decided by what else covers them | Repeating the detach returns 404 |

The first operation concerns which requests are allowed or blocked, while the second concerns where in Slack the Bundle is attached.

A detached Bundle Target can no longer be read. Get Bundle Target, which is a GET request on `/v1/organizations/claude_tag/bundles/{bundle_id}/targets/{target_id}`, returns 404 for it. The same 404 comes back when `target_id` is the identifier of a Bundle Target that belongs to another Bundle.

Repetition works differently for attaching than for detaching. Attach Bundle, sent as POST to `/v1/organizations/claude_tag/bundles/{bundle_id}/targets`, returns the existing Bundle Target when the Bundle is already attached to the channel or workspace. A second Detach Bundle request for the same target answers with 404.